The `read` tool is a requirement of skills in Claude Managed Agents (beta), and that requirement limits when a session override may empty the tool list. If the session's effective `skills`, meaning the value it would run with after overrides, is non-empty, then `tools` set to `null` or `[]` in `agent_with_overrides` produces a 400 error. With no effective skills, the same override simply clears `tools`. The Python value below succeeds or fails on that condition:

```python
agent={"type": "agent_with_overrides", "id": agent.id, "tools": []}
```